Customers of a social media scheduling tool complain about "please reconnect your account" messages that arrive even when the provider was only briefly down. The backend treats every failed token renewal the same way.

In Claude Managed Agents (beta), the failures can be told apart. For an `mcp_oauth` credential, an OAuth login for an MCP server stored in a vault of per-user credentials, call `mcp_oauth_validate` and branch on the top-level `status`:

- `valid`: the token works, and no action is needed.
- `invalid`: the grant is gone or the OAuth server rejected the refresh with a 4xx. Prompt the end user to re-authorize.
- `unknown`: a transient error occurred (5xx, 429 or a network failure). Wait and retry.

In Python:

```python
validation = client.beta.vaults.credentials.mcp_oauth_validate(
    credential.id,
    vault_id=vault.id,
)
needs_reconnect = validation.status == "invalid"
```

The reconnect message goes out only when `needs_reconnect` is true.